# Briefing: The Command Allowlist and License of the Autonomous Coding Agent Demo

**Subject.** The Autonomous Coding Agent Demo is a harness for long-running autonomous coding with the Claude Agent SDK. It lives in the `autonomous-coding` directory of Anthropic's anthropics/claude-quickstarts repository, and its README states the license as "Internal Anthropic use."

**How commands are controlled.** The demo takes a defense-in-depth approach with three layers: an OS-level sandbox for bash commands, file operations restricted to the project directory, and a bash allowlist. The allowlist names the only commands the agent may run. The README lists `ls`, `cat`, `head`, `tail`, `wc` and `grep` for file inspection, `npm` and `node` for Node.js, `git` for version control, and `ps`, `lsof`, `sleep` and `pkill` (dev processes only) for process management. A security hook blocks anything else.

**Reading a block.** "Command blocked by security hook" means the agent attempted a command missing from the allowlist. The README's position is that this is the security system working as intended. When the blocked command is actually needed, adding it to `ALLOWED_COMMANDS` in `security.py` permits it.

**Changing the list.** Edits can go in either direction. `ALLOWED_COMMANDS` in `security.py` is where commands are added to widen what the agent can run, and it is also where they are removed to narrow it.